**Q: Is `--workdir` optional on `ant beta:worker poll`? I left it off.**

It is optional, but without it the worker uses whatever directory you launched it from. For a Claude Managed Agents self-hosted sandbox (beta) on Linux, use `/workspace`, the location where Anthropic's cloud sandboxes keep skills and repositories. Create the directory before starting the worker:

```bash
sudo mkdir -p /workspace && sudo chown "$USER" /workspace
ant beta:worker poll --workdir /workspace
```

This command starts an always-on worker, the process that claims queued sessions and runs their tool calls on your host. On the Claude API it reads `ANTHROPIC_ENVIRONMENT_KEY` and `ANTHROPIC_ENVIRONMENT_ID`, so export both first. It keeps polling until you stop it. macOS can't create `/workspace` and needs a directory in your home directory.